A developer at a translation agency pulled a list of the company's cloud Cowork sessions and went looking for what was actually said in each one. She found IDs, timestamps and owners, but no conversation text, and assumed she had missed a parameter.

She had not. In the Compliance API, `GET /v1/compliance/apps/sessions/remote` (List remote sessions) covers remote sessions, which are Cowork sessions running in Anthropic-managed cloud environments, and every entry it returns holds session metadata only. Fields such as `id`, `created_at`, `organization_uuid` and `product_surface` describe a session without including its content.

Transcripts come from a different call, the messages endpoint. Her script therefore needs two steps: use the list to find the sessions of interest, then retrieve each session's transcript from the messages endpoint.